Several situations are reasons to wait before linking a cloud account to an Anthropic organization. One is that you want to link AWS GovCloud (US) or the standard account associated with it. Another is shared use by a second Anthropic organization of yours, such as the organization behind Claude Models on Google Cloud (Anthropic managed) or Claude Platform on AWS. A third is an existing data retention exemption or zero data retention (ZDR) on the account. In each, talk to the Anthropic account team before using the Verification Portal to link.